A workspace on Claude Platform on AWS is created from the AWS Console once account setup is complete, and it is bound to a single AWS region. Each workspace has an ID that you need before making API calls. Look it up in either of two places: under **Workspaces** in the Claude Console, or in the **Workspaces** section of the service page in the AWS Console.